A scheduled deployment is a feature of Claude Managed Agents (beta) that runs an agent on a recurring cron schedule. Each time the schedule fires, the platform creates a new session autonomously, so nobody has to start the run by hand. Scheduled deployments are meant for work with a predictable cadence, and typical examples are nightly triage, weekly compliance scans and hourly monitors.